"Option Design" is a set of best practices in the command-development skill of Anthropic's plugin-dev plugin, covering the choices that a Claude Code slash command offers through the AskUserQuestion tool. It recommends 2-4 options per question. Labels should be specific, clear names, and descriptions should explain what each option does. Trade-offs should be shown so that the user understands the implications, and every option should be explained at the same level of detail.